Tracing Claude spend back to the user or service account that made each request is one form of attribution an organization can automate. Others assign tokens and cost to a workspace, an API key, a model or a service tier. Administrators of a Claude Console organization will find the data similar to the Console's Usage and Cost pages, delivered programmatically. The tool for this is the Usage and Cost Analytics API, which is in beta and reports historical data.